The Usage page in Claude Enterprise organization settings, which holds spend limits, credits, and extra usage, has no permission area of its own. For a member with the "Custom" role, both it and the Billing page are unlocked by the Billing admin permission in a custom role, at View or Manage. Changing seats, updating payment methods, editing billing addresses, or configuring spend limits and extra usage takes Manage. Reading invoices, plan details, seat counts, billing addresses, and usage spend takes only View.